**Four misreadings of the Claude API's code execution tool, corrected**

The code execution tool lets Claude run code in a secure, sandboxed container. These mistaken beliefs about it are each followed by what actually holds.

**"My backend has to run the commands that Claude writes."** That describes user-defined tools, where Claude emits a `tool_use` block and the application performs the call. Code execution is a server-side tool: it runs on Anthropic's infrastructure, and the client executes nothing.

**"I need to add a shell tool and a file-editing tool next to it."** Both arrive with the code execution declaration. Claude automatically receives `bash_code_execution` for shell commands and `text_editor_code_execution` for creating, viewing and editing files.

**"Office and PDF work means installing libraries first."** Installing packages at runtime isn't possible, since the container has no internet access, and for these formats the tools are already there. The pre-installed file-processing group is:

- openpyxl and xlsxwriter for spreadsheets
- pypdf and pdfplumber for PDFs
- python-docx for Word documents
- python-pptx for slide decks
- pillow for images

**"Every hour of sandbox time is billed."** Two rules decide the cost. When code execution is used together with the web search or web fetch tools, it is free. In all other cases an organization has 1,550 free hours each month and pays $0.05/hour only for usage past that allowance. The allowance is counted per organization, so several applications in one organization draw on the same 1,550 hours. An organization that uses 1,200 hours in a month without the web tools stays within the free amount, while one that uses 1,750 pays for 200 hours, or $10.